Two questions decide which back-end tokens count for a Linked billing (beta) OAuth app on Claude Platform: who signed them, and what their claims say. The signer is the **Identity provider**, for example Kubernetes, Google Cloud, AWS, or one added through **Register a new issuer**. Claims are matched by conditions in **Advanced match options** or by a **Subject pattern** applied to `sub`. Both answers are entered on the app's **Client authentication** tab in the Claude Console.